**Two things to spot and one to miss**

Open your MCP tunnel's page in claude.ai and look for a badge reading **Beta** or the label **Beta token**. Next, see whether a section titled **Connect tokens** exists. Finding either of the first two, or failing to find the third, identifies what you have as a research preview tunnel. With such a tunnel, the upgrade-from-research-preview guidance comes first, ahead of adding another MCP server in Claude Enterprise.